A Claude API response containing the string `"session_resource_deleted"` is confirming that a resource was removed from a Managed Agents session. The string is the constant value of `type` in what `DELETE /v1/sessions/{session_id}/resources/{resource_id}` returns. That beta endpoint is Delete Session Resource, and the object that always carries this `type` is named `BetaManagedAgentsDeleteSessionResource`.